**Q: Just confirming: during prospect intake Claude can't change even one field on an existing CRM contact until I say yes?**

Right. The prospect-intake skill in Anthropic's Claude for Financial Advisors plugin tells Claude to write to the CRM only after the advisor explicitly says yes. Before that go-ahead, Claude is never to attach a file, create a record or modify anything. The rule expressly covers small edits, including changing a field on a contact that Claude found while searching for the prospect earlier in the intake. The reason given is that the prospect isn't yet a client. In practice, Claude shows you a summary of the planned CRM action and waits for your confirmation before acting.